A home-repair chatbot on Claude Fable 5.2 has two pieces of helper code. One filters out response blocks that look empty before the next turn is sent. The other reroutes a chat to Claude Fable 5.1 when a request has to be retried.

The filter should leave `thinking` blocks, which carry the model's reasoning, alone. On Claude Fable 5.2, they go back unchanged on every turn, including the empty ones.

The rerouting works, with a cost. Claude Fable 5.1 can't read Claude Fable 5.2's thinking blocks, so when a router or fallback moves the conversation, the API drops them and Claude Fable 5.1 runs without that reasoning. The request succeeds and the dropped input tokens aren't billed, but cost and latency can rise on the first turn after the switch. With the `thinking-binding-controls-2026-08-01` beta header, `input_transformations` lists each dropped block with `reason: "model_binding_mismatch"`.